Cross-session messaging in Claude Code, which lets Claude send text from one of your sessions to another with the `SendMessage` tool, can pause or stop after a long exchange of many replies. Messaging is still on in that situation, and `/list-agents` continues to work. To resume the exchange, type a prompt in the sending session.